**Q: Does `tunnel-client` open a fresh connection each time somebody uses our connector in claude.ai?**

It connects ahead of time and remains connected. In a Claude Enterprise MCP tunnel, `tunnel-client` (the tunnel client) runs inside your network and opens outbound connections to Anthropic using a connect token, one of the two tokens that an Owner creates for the tunnel in claude.ai.

When a member later uses the connector, Claude's encrypted request arrives over that existing connection. The tunnel client hands it to the proxy, `mcp-proxy`, which forwards it to your private Model Context Protocol (MCP) server. The response travels back along the same path.